# Self-check exercises on Claude API prompt caching

Prompt caching stores a prompt prefix for 5 minutes or 1 hour so that later requests read it at a lower price.

**1.** Anthropic ran its 20-issue triage job on Claude Sonnet 5 on August 19, 2026, three times with caching off and three times with it on. Sessions averaged $3.36 USD and $0.57 USD. What was the saving?

*Answer:* The difference is $2.79 USD, which is 83% of $3.36 USD.

**2.** An operator using Claude Opus 5 returns from a break longer than 5 minutes and wants a fast reply. Which measured result is relevant?

*Answer:* On Claude Opus 5 and Claude Sonnet 5, the 1-hour duration preserved warm-cache latency for the turn after a pause.

**3.** A Claude Sonnet 5.5 workflow waits 45 minutes before every turn. A colleague proposes keep-alive requests, small calls that refresh the 5-minute cache. Is that cheaper than the 1-hour duration?

*Answer:* No. Re-billing keep-alive sessions at 1-hour prices showed keep-alive costing 66% to 73% more at 45 minutes. It was also dearer at shorter waits before every turn: 9% to 10% more at 20 minutes and 7% more at 6 minutes.

**4.** A coding agent reads 60% of its input tokens from the cache on requests with 30 prior tool calls. Is that typical?

*Answer:* It is low. In a six-hour production sample, coding requests with 25 or more prior tool calls were about 92% cache read, 7% cache write and under 1% uncached. Over the 14 days ending August 23, 2026, about 72% of coding organization-days (one organization's agent-loop traffic for one day) read 80% or more.